**Why doesn't `toolUseBlock.name()` match my Java class name?**

*I registered `GetWeather` and my check for `"GetWeather"` never succeeds.*

The tool's name isn't the class name verbatim. When you pass a class to `addTool()` on the beta `MessageCreateParams` builder, the Anthropic Java SDK takes the class's simple name and converts it from camel case to snake case, with all letters in lowercase. Your `GetWeather` class is thus the tool `get_weather`. That converted name appears on Claude's tool calls, and it is what `name()` on a `BetaToolUseBlock` returns.

```java
if ("get_weather".equals(toolUseBlock.name())) {
    GetWeather tool = toolUseBlock.input(GetWeather.class);
}
```

Should you want a name of your own choosing, annotate the class with `@JsonTypeName`.